**Our engineers and our product lead disagree about whether a Claude feature is promptable. Who breaks the tie?**

Take it to your Anthropic account team, and do it before you go live. Describe three things: what end customers (your own customers) can enter, what they see, and how your product enforces the limit.

While you wait, the default is to treat the offering as promptable, the category for open-ended instructions plus open-ended output. In practice, that means each end customer has to be eligible when you first serve them with Enterprise Frontier Safeguards (EFS), and the same rule covers zero data retention (ZDR) on the certain models where it applies. Other end customers can still be served with standard data retention and human review.